The Airtable connector for Claude, according to its listing in the Claude marketplace, supports three kinds of work carried out entirely through conversation: asking questions about Airtable data, creating and updating records, and analyzing the data. The listing adds that users can make quick updates to Airtable without leaving the chat, so a small change to a record can be requested inside Claude itself.